**Q: How does Anthropic's brand-review skill break down a brand's voice? I want something more concrete than "friendly but professional."**

The brand-review skill, run as `/brand-review` from the Marketing plugin in the anthropics/knowledge-work-plugins repository, defines or evaluates a voice by positioning attributes on seven spectrums, each with two ends:

- Formality runs from formal and institutional to casual and conversational.
- Authority runs from expert and authoritative to peer-level and collaborative.
- Emotion runs from warm and empathetic to direct and matter-of-fact.
- Complexity runs from technical and precise to simple and accessible.
- Energy runs from bold and energetic to calm and measured.
- Humor runs from playful and witty to serious and earnest.
- Innovation runs from cutting-edge and forward-looking to established and proven.